**`subject_prefix` missing from an Okta rule: the warning**

`subject_prefix` belongs in the `match` block of any Anthropic federation rule that trusts Okta. In Workload Identity Federation (WIF) for the Claude API, a federation rule decides which Okta tokens may be exchanged for an Anthropic access token. Without `subject_prefix`, the rule matches every service app on the Okta authorization server, because all of those apps share one issuer. The practical result is that any team able to register a service app on that server could obtain a federated Anthropic token.